A property-management software vendor uses Claude on Amazon Bedrock in two ways. Staff have an internal tool that summarizes support tickets, and landlords who subscribe get a tenant-notice writer. One of the larger landlords asks whether the vendor can extend Anthropic's enterprise safeguards to it as a customer.

The two uses call for different instructions. The safeguards are Enterprise Frontier Safeguards (EFS), in beta on Amazon Bedrock. Anthropic's page "Enterprise Frontier Safeguards on Amazon Bedrock" addresses an organization using EFS for itself, which fits the internal ticket tool. There, the vendor gets access and completes setup through AWS.

Providing EFS to subscribers is the other case. For the landlord's request, the vendor's developer should follow the guide titled "Offer Enterprise Frontier Safeguards on Amazon Bedrock" in place of the ordinary setup page.